Max output for Claude Opus 4.7 has two values, depending on the API. The synchronous Messages API caps a response at 128K tokens. The Message Batches API raises the limit to 300K tokens, but this higher limit is a beta feature and requires a beta header:

```text
output-300k-2026-03-24
```

The 300K figure therefore depends on two conditions together: the work goes through the Message Batches API, and the beta header is included.